Claude's verification-code finding, the feature that retrieves a two-step verification code from a connected app during a browser task and fills it with the user's OK, had a scheduled default-on date for Enterprise plans. Anthropic's changelog of December 18, 2026 said that on Enterprise plans it would turn on by default on January 19, 2027. That same entry announced general availability on Team plans.